A "No" for zero data retention (ZDR) in the Claude API's feature eligibility table marks a fundamentally stateful feature: the Batch API stores your jobs, the Files API stores your files, and code execution runs in persistent containers. Under Legacy ZDR, a request that uses one is not blocked unless the table says otherwise. That specific data leaves your Legacy ZDR arrangement and is retained under the feature's documented policy. Your Anthropic account representative can discuss deletion options for it.